Month-end at a dental laboratory means running one Python notebook twice. The developer pastes in one secret to pull Claude Enterprise cost reports, then pastes in another to fetch each technician's spending cap, and finally joins the two tables by hand.

The swap is unnecessary, because an Enterprise Admin API key is not tied to a single API. A scope is a named permission on the key, and one key can carry scopes belonging to different APIs. This notebook needs two: `read:analytics`, which reads reports through the Claude Enterprise Analytics API and the Usage and Cost Analytics API, and `read:spend_limits`, which reads each member's spend limit through the Spend Limits API.

The primary owner selects both scopes on the same key. An organization owner cannot do this, since that role can select only Compliance API scopes.